# Design Note: A Plugin-Driven Agent That Never Rewrites Its Prefix

**Context.** Our Claude API agent lets users enable plugins during a session, which brings new tools and instructions. The naive design rebuilds `system` and `tools` on every request.

**Why we reject it.** Rebuilding restarts the prompt cache. On models that run the preserved-thinking check it does further damage: thinking blocks belong to the conversation that produced them, and editing `system`, `tools` or earlier messages invalidates that reasoning. The same edits cause both problems, so one rule covers both. `system` and `tools` stay fixed for the session, and `messages` only grows.

**How changes are expressed.** Each mechanism below has its own model availability, which we verify at configuration time.

- Enabling or disabling a plugin's tools appends `tool_addition` or `tool_removal` blocks.
- Plugin instructions arrive as a mid-conversation system message, meaning `role: "system"` within `messages`.
- One-off guidance uses a turn-scoped reminder with `clear_at`, so it does not persist.

**What the thinking check ignores.** `cache_control` markers, `effort`, `max_tokens` and `tool_choice` are outside it. Top-level `effort` still stays constant, because changing it between requests restarts the cache.

**Cache layout.** We follow the robust pattern for agent loops: a single explicit breakpoint closes the static prefix, and top-level automatic caching handles the tail. We avoid automatic caching alone, which in some cases only adds a surcharge.

**Versioning.** Each session record stores its original `system` and `tools` bytes. A deploy that trims either field reaches new sessions only. Without this, live sessions would absorb one cold miss and, where the check is enforced, be rejected until their thinking blocks were dropped.